**Does the MCP Registry scan servers for vulnerabilities before listing them?**

It delegates that job. The MCP Registry, the official metadata repository for publicly accessible Model Context Protocol (MCP) servers and currently in preview, hands security scanning to two parties. The first is the underlying package registries, such as npm, PyPI and Docker Hub, which host the packages and perform their own security scanning and vulnerability detection. The second is downstream aggregators, such as MCP server marketplaces, which pull metadata from the MCP Registry and can add their own security checks, ratings or curation. The registry's own focus is namespace authentication and hosting server metadata.